**Q: Biggest obstacles to deploying AI agents?**

In the 2026 State of AI Agents Report on claude.com, integration with existing systems ranked first, cited by 46% of respondents. Cost of implementation came next at 43%, and data access or data quality followed at 42%. The survey asked which challenges organizations had encountered so far or anticipated encountering with deploying AI agents, so the percentages combine actual and expected problems. Integration was cited at similar rates across company sizes: 44% of startups and small and mid-sized businesses, 46% of mid-market companies and 46% of enterprises. The report describes these barriers as predictable and addressable.